In late November 2025, a backend developer at a furniture retailer heard that Claude could now be made to return data in a fixed shape, and she wanted to know which models this covered before planning her next sprint. The feature was structured outputs, which Anthropic announced for the Claude Developer Platform on November 14, 2025. Anthropic described it as ensuring that API responses always match the JSON schemas or tool definitions a developer specifies. At launch it was a public beta for two models, Claude Sonnet 4.5 and Claude Opus 4.1. Claude Haiku 4.5 was not part of the launch, and the announcement listed its support as coming soon. For her sprint, that meant building on Sonnet 4.5 or Opus 4.1 and treating the feature as a beta.